**Q: Draft of the skill is done. What happens next with skill-creator?**

Testing begins. Anthropic's skill-creator skill, found in the `anthropics/claude-plugins-official` repository, tells Claude to come up with 2-3 realistic test prompts once the draft is written. These should be the kind of thing a real user would actually say.

Claude then shares the prompts with you to check whether they look right or need additions. The suggested wording, which Claude doesn't have to use exactly, is: "Here are a few test cases I'd like to try. Do these look right, or do you want to add more?" After that, Claude runs them.